**Finding the splitting method that works for the data**

Reliable performance on a project's own data and requirements is what makes one way of splitting documents the "best" for Retrieval Augmented Generation (RAG) with Claude on Google Cloud's Vertex AI. Developers get there by beginning with something simple, trying it against their actual documents and use cases, and adjusting according to what the tests show. This repeated cycle is why text chunking is often described as iterative.